**Voyage AI embeddings on AWS Marketplace**

Voyage AI embeddings can be deployed through AWS Marketplace. The evaluation answers in the Claude Cookbook guide "Retrieval augmented generation" (July 2, 2024) give five steps:

1. Subscribe to the model package on AWS Marketplace.
2. Agree to the terms.
3. Get the Product ARN for your region.
4. Create a JupyterLab space in SageMaker Studio.
5. Upload Voyage's notebook and follow it.